**`tsconfig.json` for the TypeScript MCP server quickstart**

`tsconfig.json` goes in the project root of the TypeScript Model Context Protocol (MCP) weather server. It targets `ES2022`, uses `Node16` for both `module` and `moduleResolution`, reads from `./src` and writes to `./build`. Four boolean options are switched on, everything under `src` is included, and `node_modules` is excluded.

```json
{
  "compilerOptions": {
    "target": "ES2022",
    "module": "Node16",
    "moduleResolution": "Node16",
    "types": ["node"],
    "outDir": "./build",
    "rootDir": "./src",
    "strict": true,
    "esModuleInterop": true,
    "skipLibCheck": true,
    "forceConsistentCasingInFileNames": true
  },
  "include": ["src/**/*"],
  "exclude": ["node_modules"]
}
```